**`BetaComputerMemberName` and `BetaComputerMemberInput`**

`BetaComputerMemberName` and `BetaComputerMemberInput` are types in the Claude TypeScript SDK. They are used when you override `execute` on `BetaAbstractComputerToolset20260801`, the beta class for the computer use tool: `name` is typed as `BetaComputerMemberName`, and `input` as `BetaComputerMemberInput`. Both come from `@anthropic-ai/sdk/resources/beta`.

```typescript
import type {
  BetaComputerMemberInput,
  BetaComputerMemberName
} from "@anthropic-ai/sdk/resources/beta";
```